Five of the six connector categories in the design plugin from Anthropic's knowledge-work-plugins repository come with at least one included MCP server (a connector to an outside tool). The sixth has none. For that category the plugin names four products as options, Amplitude, Mixpanel, Heap and FullStory, without including a server for any of them. The category in question is product analytics, whose placeholder in plugin files is `~~product analytics`.